In a warehouse planning app, Claude consults another model while drafting shift schedules, and the developer shows that guidance in a side panel. The panel sometimes reads "undefined", because his code always looks for a text field.

That guidance comes from the advisor tool in the beta Claude Messages API. Its outcome is an `advisor_tool_result` content block with a `tool_use_id` and a `content` field that takes one of three shapes. An `advisor_result` has `text` and `stop_reason`. An `advisor_redacted_result` has `encrypted_content` and `stop_reason`, with no `text`; its opaque content must be round-tripped verbatim and not inspected or modified. An `advisor_tool_result_error` has an `error_code`. The panel should branch on the inner `type`, as in this JavaScript on the parsed block:

```javascript
const c = block.content;
switch (c.type) {
  case "advisor_result":
    console.log(c.text);
    break;
  case "advisor_redacted_result":
    console.log("Advice not viewable");
    break;
  case "advisor_tool_result_error":
    console.log(c.error_code);
    break;
}
```